**My understanding is that the Pinecone plugin's query command in Claude Code can search an index with or without a reranker. Do I have that correct?**

That is correct, because the reranker is optional. The slash command is:

```
/pinecone:query
```

It searches your Pinecone indexes interactively from within Claude Code. When you use it, you specify an index name and a namespace, and you can add a reranker if you want one. Of those three inputs, the reranker is the one that the plugin's marketplace listing marks as optional. The listing presents the command as a way to explore indexes quickly.